**Q: Anthropic splits things into "commercial" and "consumer." Which side do the Claude API, Claude for Work, Claude Pro and Claude Free fall on?**

Claude for Work and the Claude API are commercial products. Claude Free and Claude Pro are consumer products. These four names are examples of each category rather than a complete list.

The split matters when you read Anthropic's guidance on its Data Processing Addendum (DPA). The rule that the DPA is automatically incorporated into the Commercial Terms of Service, and accepted along with them, is stated for commercial products, while consumer products have separate guidance. Access to Claude through a third-party platform or service provider is its own case, governed by that platform's terms of service.